An application that runs on claude-sonnet-4-6 can let Claude examine and edit text files without switching models. The same holds for claude-haiku-4-5-20251001 and for the Opus models claude-opus-4-5-20251101, claude-opus-4-6, claude-opus-4-7 and claude-opus-4-8. These six are the Claude 4-series models that support the capability on Claude Platform, which is provided by the Anthropic-defined text editor tool.